**The `file` and `url` image sources in `anthropic_beta_deployments`**

`file` and `url` are two of the nested attributes of `items.initial_events.user_message.content.image.source` in the `anthropic_beta_deployments` data source of the Anthropic Terraform provider (public beta). Each describes an image in a deployment's initial user message with one read-only string. The `file` block exposes `file_id`, the ID of a previously uploaded file. The `url` block exposes `url`, the URL of the image to fetch.

```
items.initial_events.user_message.content.image.source.file
  file_id  (String)
items.initial_events.user_message.content.image.source.url
  url      (String)
```